To restrict an organization to trusted networks, start from its settings page. Claude Enterprise owners open claude.ai, go to **Organization settings** and choose **Organization and access**. In a Claude Platform organization, the place to go is platform.claude.com/settings/security, the Claude Console's Security page. Either page carries the control for IP allowlisting (beta), labeled **IP allowlist**. Turn it on, and note that access stays as it was until the change is saved.